The 400 error for a not-yet-available date, returned by the Claude Enterprise Analytics API's engagement and adoption endpoints, names the most recent day that has data. Clients should check this response instead of assuming a fixed availability time, because exact freshness varies by query. Data that is still missing well past the typical 1-day lag usually points to a data pipeline failure on Anthropic's side; contact support if the gap persists.